An online furniture shop written in Ruby needs its Claude agent to start a slow catalog re-index and keep chatting meanwhile. Async tools on the Claude Messages API fit: answer the call with `status: "running"` and send the outcome later. The developer wants a Ruby starting point.

The docs tutorial "Build an async tool loop" has one. Its program exists in Python, TypeScript, C#, Go, Java, PHP, Ruby and Rust. To select a language other than Python, add `?sdk_languages=<name>` to the tutorial's URL, with `typescript`, `csharp`, `go`, `java`, `php`, `ruby` or `rust`. Here that is:

```
?sdk_languages=ruby
```

The program comes in five parts that go in one file in order. It leaves out progress updates, later user messages, failed requests beyond the SDK's retries, the server tool, MCP connector and programmatic tool calling cases, and `thinking` and `fallbacks`.